After a clean demo, a moving company's developer is ready to paste a short prototype into the dispatch app. The prototype runs one slow scheduling tool in a thread, asks the agent for a customer email meanwhile, and ends like this in Python:

```python
case "session.status_idle":
    if event.stop_reason.type != "requires_action":
        break
```

That is a minimal client for async tools in Claude Managed Agents (beta header `managed-agents-2026-04-01`). It leaves the loop at the first idle stop reason other than `requires_action`, the reason that signals a call waiting on the client.

Three assumptions come with this design: the agent makes one call to the tool, there is no budget, and no other call waits on the client. The developer should confirm that all three hold for the dispatch app. The application also needs to handle failures, such as a stream that ends early.